**Q: We're thinking of adding a new component to our program. Do I have to start a fresh theory-of-change diagram with Claude?**

No. Describe the change in the same conversation and Claude redraws the causal chain with the new component slotted in. It surfaces the assumptions you have just introduced alongside the ones the chain already had. Suppose you run a youth mentoring program and want to involve families. You could write:

"Redraw this with a family engagement component added alongside the mentoring. What new assumptions does that introduce, and does it change any of the existing arrows?"

The arrows are the links between boxes, so the second question asks Claude whether the addition alters any connection that was already in your diagram.